Ultraplan was a feature of Claude Code, Anthropic's agentic coding tool, and it was removed in version 2.1.222. The changelog entry for that version reads "Removed ultraplan feature". It was the only removal listed for 2.1.222, a release whose other entries concerned auto mode safety, skill refusals, diffs and Remote Control auto-start.